An events agency runs a small service that does a long chain of work whenever Zoom reports something, and it replies to Zoom only after all of that work is finished. The operations manager notices that the same job sometimes runs two or three times and asks the contractor who wrote it why.

The pattern matches an entry called "Timeouts / Retries / Duplicate Events" in the webhooks troubleshooting guide of the Zoom plugin, in Anthropic's knowledge-work-plugins repository. The symptom it describes is that Zoom retries delivery and the integration processes the same event multiple times.

One of its fixes is to respond fast: "acknowledge ASAP, then enqueue work". The contractor splits the handler in two. It answers Zoom as soon as possible and puts the slow work on a queue to run afterwards. The guide pairs this with a second fix, making handlers idempotent.